**Options object of the `unstable_v2_*` functions**

`unstable_v2_createSession`, `unstable_v2_resumeSession` and `unstable_v2_prompt` are V2 functions of the Claude Agent SDK, and each accepts an options object in which the model is set, such as `{ model: 'sonnet' }`. In these TypeScript calls the object is the only argument when creating a session, follows the session ID when resuming, and follows the prompt in the one-shot call.

```typescript
unstable_v2_createSession({ model: 'sonnet' });
unstable_v2_resumeSession(sessionId, { model: 'sonnet' });
unstable_v2_prompt('Question?', { model: 'sonnet' });
```